New revisions of a quiz-formatting skill keep appearing in a pub-trivia app, although its developer blocked the build server from creating anything. The server uses Claude Platform on AWS, and its IAM policy denies `aws-external-anthropic:Create*`. For skills, that wildcard catches `CreateSkill`, which covers only `POST /v1/skills`. Versions are handled by another action:

```text
CreateSkill   POST   /v1/skills
UpdateSkill   POST   /v1/skills/{id}/versions
              DELETE /v1/skills/{id}/versions/{version}
DeleteSkill   DELETE /v1/skills/{id}
```

Adding or removing an individual version maps to `UpdateSkill`, so the deny on `Create*` leaves version creation open. `DeleteSkill` is equally narrow and covers only deleting the skill itself. To lock every write route under `/v1/skills`, the developer denies `CreateSkill`, `UpdateSkill` and `DeleteSkill` together.